**I'm new to open source and found some material someone else wrote that would suit k12-teacher-skills really well. I assumed I could just fold it into my own submission. Is that fine?**

Folding it in is not the route the agreement describes. Section 7, "Third-Party Work," of the k12-teacher-skills Individual Contributor License Agreement v2.2 lets you submit work that isn't your original creation to Anthropic, PBC, but separately from any Contribution of your own. You identify the complete details of where it came from and of any license or other restriction you are personally aware of, including but not limited to related patents, trademarks and license agreements. You also mark the work conspicuously as "Submitted on behalf of a third-party: [named here]".